**Q: What exactly does the tool runner in the Claude SDKs do automatically?**

It does four jobs. First, whenever Claude calls one of your tools, the runner executes it. Second, it handles the request/response cycle with the API, so you don't write the back-and-forth yourself. Third, it manages conversation state as tool calls and tool results accumulate. Fourth, it provides type safety and validation for your tools. The tool runner is a beta feature of the Claude SDKs. Your part is to define the tools with the SDK helpers and then use the runner to run them.